**I typed `/resume` in a Claude Desktop SSH session and most of my old Claude Code sessions show up, but one is missing. I ran nearly all of it on Amazon Bedrock and only opened it once with my Claude account. Shouldn't it be there?**

That one opening is enough to exclude it. Claude Desktop offers a session that is saved on the host only if the whole session ran on Amazon Bedrock. It leaves out any session that was ever opened under a Claude sign-in, and any session that holds a reply from another provider.

For a session that ran entirely on Amazon Bedrock, make sure that you started the new session in the folder that the earlier one ran in.